**Q: What URL does Claude Code call for Claude Platform on AWS, and can I swap it for our LLM gateway?**

By default, Claude Code sends Claude Platform on AWS requests to `https://aws-external-anthropic.{region}.api.aws`. It fills in `{region}` using the same precedence that it applies when resolving the region on Amazon Bedrock.

To replace that endpoint, set the `ANTHROPIC_AWS_BASE_URL` environment variable. It is meant for two cases: custom regions, and routing traffic through an LLM gateway like yours.

```bash
export ANTHROPIC_AWS_BASE_URL="https://gateway.example.com"
claude
```

This variable overrides the Claude Platform on AWS endpoint specifically. Amazon Bedrock has its own override, `ANTHROPIC_BEDROCK_BASE_URL`.